`onRecording2MP4Processing` and `onRecording2MP4Done` are the two Zoom Meeting SDK callbacks that track a local recording's conversion to MP4. The first, `onRecording2MP4Processing(int iPercentage)`, reports progress. The second, `onRecording2MP4Done(bool bsuccess, int iResult, const zchar_t* szPath)`, reports completion: on success `szPath` is the saved file's path, and on failure `iResult` is the error code. The completion handler in the partner-built Zoom plugin's Windows example has this body:

```cpp
if (bsuccess) {
    std::wcout << L"Recording saved to: " << szPath << std::endl;
} else {
    std::cerr << "Recording conversion failed with error: " << iResult << std::endl;
}
```